To make a new federation rule for an organization in the Claude API, or to see the rules that the organization has, a caller needs an `org:admin` OAuth access token, because Admin API keys are not accepted for either task. Creation uses **POST** and listing uses **GET**, both on the same path. These endpoints are named Create Federation Rule and List Federation Rules:

```
POST /v1/organizations/federation_rules
GET /v1/organizations/federation_rules
```